The `/thesis` slash command belongs to the equity-research vertical plugin in Anthropic's GitHub repository anthropics/financial-services. It is defined in the file `plugins/vertical-plugins/equity-research/commands/thesis.md`, whose front matter gives the command a one-line description and a hint about the argument it expects:

```
---
description: Create or update an investment thesis
argument-hint: "[company ticker]"
---
```

The description covers two jobs, creating an investment thesis and updating one. The argument hint shows that the value passed to `/thesis` is a company ticker.